Monitoring, alerting and observability tools that already watch a workflow system need no changes when that system is exposed through a thin Model Context Protocol (MCP) wrapper that maps its APIs to tasks. The reason is that almost all execution still takes place within the existing workflow-management system. This benefit was claimed for the design in SEP-1686 (Tasks), the MCP proposal dated 2025-10-20 that introduced the task primitive for call-now, fetch-later requests.